To pick a foundation for its cloud cost platform, the FinOps company Pelanor compared several AI models. One model outperformed the other leading models on instruction following, schema comprehension, optimal tool usage and integration with structured enterprise workflows, according to Anthropic's case study of that evaluation. That model was Claude 3 Opus, and the result led Pelanor to build its platform on Claude.